Lucía is a QA engineer who writes unit tests that must run offline. One test covers the code path that removes an agent setup, and she needs a realistic fake reply for the success case without deleting anything real.

Her code calls Delete Environment, a beta endpoint of the Claude API reached with `DELETE /v1/environments/{environment_id}`. When the call succeeds it returns HTTP 200 with a JSON body such as this one:

```json
{
  "id": "env_011CZkZ9X2dpNyB7HsEFoRfW",
  "environment_id": "env_011CZkZ9X2dpNyB7HsEFoRfW",
  "type": "environment_deleted"
}
```

Lucía saves that body as her fixture and sets the mock's status to 200. Her assertions check that `type` equals `environment_deleted` and that `environment_id` matches the ID that was requested. She writes no assertion on `id`, because that field is deprecated and always repeats the value of `environment_id`.